**A notice that the driving app didn't respond**

An application reading the message stream of a Claude Agent SDK session may find a notice stating that the app driving the session failed to respond. It shows up on the first timeout of a `SessionStart` or `Stop` callback in the main session, and each of those hook types yields no more than one notice for as long as the app remains unresponsive. The object that carries the notice is an `SDKInformationalMessage`.